A Claude API prompt can open with a long, unchanging prefix and still never hit the cache. This happens when `cache_control` sits on a block that varies per request, such as a timestamp, per-request context, or the incoming message. Prompt caching writes an entry only at that marked point, the breakpoint, so the changing block keeps the prefix hash from ever matching. The stable text ahead of it has no entry of its own, and the mechanism that searches for earlier entries, the lookback, can locate only what previous requests stored at their breakpoints.